**Briefing: toolchain and data model in the Canopy specification**

*Subject.* Canopy is a JIRA-like project management application. Its specification, `prompts/canopy/BUILD_PLAN.md`, sits in the GitHub repository `anthropics/riv2025-long-horizon-coding-agent-demo`, which was built for the AWS re:Invent 2025 demo and is archived and no longer maintained.

*Environment.* Development needs Node.js 20+, with pnpm or npm managing packages. A modern browser is also listed: Chrome, Firefox, Safari or Edge.

*Build.* Vite produces static output, which is code-split and minified for CDN delivery. Styling uses Tailwind CSS v4 through the `@tailwindcss/vite` plugin, and React Router handles client-side routing. Source maps support debugging, and production builds may omit them.

*Type inventory.* `shared/src/types.ts` exports types inferred from Zod schemas. Six are common: `IssueType`, `Priority`, `SprintStatus`, `StatusCategory`, `Pagination` and `ErrorResponse`. Projects have `CreateProject`, `UpdateProject` and `Project`, and sprints have `CreateSprint`, `UpdateSprint` and `Sprint`. Issues have `CreateIssue`, `UpdateIssue`, `Issue` and `BulkUpdateIssues`. Boards have `BoardColumn`, `Board` and `UpdateBoard`, comments have `CreateComment` and `Comment`, and search has `SearchQuery` and `SearchResult`.

*The project entity.* Its fields fall into four groups:

- Identity: a uuid `id`, a unique uppercase `key` of up to 10 characters ("CAN", "PROJ"), a required `name` of up to 100 characters and an optional markdown `description`.
- People: `leadUserId`, plus an optional `defaultAssigneeId` for auto-assigning new issues.
- Appearance: a hex `color` and an `icon`, either an emoji or an icon name.
- Bookkeeping: `issueCounter`, which generates issue keys like CAN-123, the `createdAt` and `updatedAt` dates, the `isArchived` boolean and a `settings` object for workflow customization and permissions.